**Working with contact records and bulk imports from Claude**

For bulk imports, a Claude marketplace connector provides `bulk_import_contacts` and `bulk_import_status_list`. For other contact work it has `list_contacts` and `get_contact`, along with `create_or_update_contact` and `update_contact`. Three more, `get_top_contacts`, `get_contact_score_values` and `list_contact_activities`, carry names that refer to top contacts, score values and activities. Every one of these tools belongs to the ActiveCampaign connector for Claude.